**Q: When people say MCP sampling is deprecated, they only mean the `sampling/createMessage` call, right? The task-related capability is separate?**

It covers both. SEP-2577, the Model Context Protocol (MCP) proposal created on 2026-04-14, lists two identifiers under the deprecated Sampling feature:

```
sampling/createMessage
ClientCapabilities.tasks.requests.sampling
```

The first is the server-to-client request through which an MCP server asks the client for an LLM completion. The second is the client's task-augmented sampling sub-capability, and it is deprecated together with the request. If your client or server uses either one, include it in your migration plan. SEP-2577 removes no types and changes no capability negotiation during the deprecation period, so both continue to behave as before in that window.